Traces in OpenTelemetry format, produced by the Claude API or the Anthropic SDK, help with debugging requests that failed or ran slowly. They also let a team follow token spend and latency, and they supply real traffic from which to build evals. Beyond those uses, a request to Claude can appear within the traces of the application that made it, tied to the user or the feature responsible for sending it.